**The `claude` and `claude "task"` shell commands**

`claude`, run from a terminal, starts Claude Code in interactive mode. Adding quoted text after it, in the form `claude "task"`, also starts interactive mode and supplies that text as the initial prompt.

```bash
claude
claude "fix the build error"
```

Both are shell commands, which means they are run from the terminal to start Claude Code, as opposed to session commands typed inside Claude Code after it starts.